Doppel's threat intelligence reports, which its analysts write for customers, once took two to four days to produce by hand. According to Anthropic's Doppel case study, a report now takes hours. The reason is that AI agents, including ones built on Claude, handle the evidence gathering and synthesis. Doppel is a platform that stops phishing and other social engineering attacks.